**I keep hearing "inference hooks" mentioned around our Claude Enterprise rollout, and honestly I'm lost. What do they do when someone types a prompt?**

They put a checkpoint in front of the model. With inference hooks, a security feature for Claude Enterprise organizations, every governed prompt is first sent to an AI security server. Your organization can run that server itself, or your security vendor can run it. Inference, meaning the model's processing of the prompt, does not start until the server replies with one of two verdicts: allow or deny. So the order is prompt, then security server, then verdict, and only after that does Claude begin work on an allowed request.